A slow, uncached turn right after changing the model in Claude Code is expected, even though the conversation has not changed by a single character. The explanation is that every model has a prompt cache of its own. What one model processed and cached cannot be reused by another, so the first request after a model switch is computed in full.